**Q: We moved our executor from Claude Opus 5 to Claude Opus 5.5, still at `low` effort. Should I expect it to lean on the advisor the same way?**

Check your consult rate, because Anthropic saw very different behavior on Chartography, a chart-reading benchmark run on Claude Managed Agents. An advisor is a stronger model that the working model can consult. On September 20, 2026, Claude Opus 5.5 at `low` consulted its Claude Fable 5.1 advisor on 1 of 300 tasks, whereas low-effort Claude Opus 5 had consulted on 88% of tasks in August.

The three Opus 5.5 runs with the advisor configured scored 59, 63 and 63, below its three solo runs at 70, 68 and 68. All six ran with server-side fallback off and a safety classifier judging every tool call.